The data team at a water utility keeps filing tickets asking the administrator to hook Claude Desktop up to one more internal tool. The administrator, Hamid, would like that team to handle it themselves without opening the same door to the whole staff.

Claude for Government has a setting for this. Release 2026.09.22.1 added **Let members add their own connectors** under Config > Integrations. It is off by default, and turning it on lets members add connectors of their own in Claude Desktop.

The setting exists at three levels: tenant, organization, and group. Because Hamid wants it for one team only, he opens Config > Integrations at the group level for the data team's group and turns on **Let members add their own connectors** there.